An associate at a private equity firm spends most of the day in Microsoft Outlook, following several live deals through long email chains. To get help from Claude, she copies messages into a separate chat window and pastes the answers back.

Claude for Outlook removes that copying. It is an add-in that brings Claude into the Outlook inbox and calendar, so she can work with it inside Outlook. It is built for professionals whose work runs through email, including private equity and investment banking associates managing deal flow, in-house legal teams running counterparty negotiations, and consultants tracking multiple client threads. If she has a Pro, Max, Team, or Enterprise plan, she can install it from its Microsoft AppSource listing with "Get it now", open an email, select the Claude button, and sign in with her Claude account.